A firewall administrator at a retail chain blocks outbound traffic by default and opens hosts one ticket at a time. A new ticket says only "let Claude reach our Microsoft files and mail." The chain runs Claude Desktop on third-party inference.

The hosts to open depend on which Microsoft 365 connector the devices use. With the remote connector, hosted by Anthropic, devices need egress to `login.microsoftonline.com` and the connector host.

The local connector, built into the desktop app, calls Microsoft 365 directly from the device and needs a longer list:

- `login.microsoftonline.com`
- `graph.microsoft.com`
- the tenant's SharePoint and OneDrive hosts
- `*.svc.ms`

The Microsoft sign-in host appears on both lists. Before writing rules for the rest, she asks the requester whether the deployment is remote or local.